**`IllegalArgumentException` from `addTool()` before I've sent anything to Claude. Why?**

*My tool class has a `Map` field. I thought only the server validated schemas.*

The Anthropic Java SDK validates locally too. On the beta `MessageCreateParams` builder, the `addTool()` method that takes a tool class derives a JSON schema from it and, by default, checks that schema on the spot. Whatever the check disallows triggers an `IllegalArgumentException`. A `Map` field is one such case, and the `minimum` keyword is another.

```java
static class TagItem {
    public Map<String, String> tags;
}

// Throws IllegalArgumentException
MessageCreateParams.builder().addTool(TagItem.class);
```

One way out is to restructure the class so the `Map` field is gone. Passing `JsonSchemaLocalValidation.NO` as a second argument instead skips the local check for that tool and leaves validation to the API.